**Q: My kid scrambled a 3x3 puzzle cube and I'm hopeless at these. Is there something for Claude that walks me through fixing it, move by move?**

Yes. Cube Solver is a plugin listed in the Claude marketplace for getting a mixed-up 3x3 puzzle cube solved. You give Claude the state of the cube in one of two ways: send photos of the six sides, or type the colors. Claude then makes a sheet that shows every turn as a numbered picture with an arrow. The Cube Solver sheet also shows how the front of the cube has to look after every five turns, so you can compare your cube against it as you work through the numbered turns.